Late on a Thursday, Obi, an event planner, hands Claude a long vendor comparison from his office computer. He has to leave for a venue walkthrough and considers propping the laptop open on his desk so that the work continues.

That workaround is unnecessary for Claude Cowork sessions in the cloud. They keep running in the background, and he can open the session from any surface to check its progress. Cloud sessions and files live with his Claude account and follow him across desktop, web, and mobile. Obi is on a Max plan, which includes Cowork on web and Claude Mobile, so he opens the session on his phone from the venue.

Local sessions are the exception. On Pro, Max, and Ultra plans, tasks started on a computer before October 6 need the Claude Desktop app open throughout.